`model`, on an agent object returned by the Managed Agents Create Agent endpoint, is a `BetaManagedAgentsModelConfig` object and not a bare string. It holds the model identifier in `id` alongside three settings: `effort` (how hard Claude works on each inference call), `inference_geo` (the geographic region for inference) and `speed` (the inference speed mode). The endpoint is `POST /v1/agents` in the Claude API, in beta behind the `anthropic-beta` value `managed-agents-2026-04-01`.

```json
{"model": {"id": "claude-opus-5-5", "speed": "standard"}}
```

This excerpt shows only `id` and `speed`.